Assembling context by hand was part of the job when Uber's security team first used Claude for threat modeling, a period before Claude Code existed. By October 13, 2026, when Anthropic published its interview with the team's leader, Uber CISO (Chief Information Security Officer) Philip Martin, Claude was collecting the context on its own from code, design docs and ticket history. The model doing that gathering was Claude Fable.